A new product feature with AI in it may call for product counsel as well as a governance triage. If such a feature is part of a product launch, Claude is told to advise bringing product counsel in and to name `/product-legal:launch-review` as the command to use, provided that plugin is installed. The launch review is described as spotting the AI component and sending the matter back to ai-governance-legal. This routing rule is the product counsel handoff in Step 5 of that plugin's use-case-triage skill, in Anthropic's claude-for-legal repository.